**Updating prompt text mid-conversation from a Claude Code mod**

Getting new wording for a system prompt section or a tool description to Claude while a conversation is running costs one slower, more expensive turn, because the prompt cache starts over. A mod does it in two steps. It makes its hook run again with `$.ui.invalidate('prompt.section')` or `$.ui.invalidate('tool.describe')`, and the hook returns the new wording, which Claude gets on the next turn:

```js
{ text, breakPromptCache: true }        // a section
{ description, breakPromptCache: true } // a tool description
```

The `breakPromptCache` field needs Claude Code v2.1.321 or later.